# Dated tool versions and Claude Sonnet 5.6

Tools such as computer use and the text editor carry a version date in their identifier, and each model accepts certain versions. Claude Sonnet 5.6 narrows the set.

**Computer use.** Support comes through one identifier, the `computer_toolset_20260801` toolset. Every earlier computer use version draws a 400 error. For teams on Claude Sonnet 5.5 or Claude Haiku 5.5, the place to look is Amazon Bedrock, where those two models accept `computer_20251124`. That code breaks once the model changes to Claude Sonnet 5.6.

The move has three parts. First, the toolset takes the place of the old tool, and the old tool's beta header goes away. Second, the request and the agent loop (the code that carries out actions and returns results) are updated, since Claude Sonnet 5.6 can issue several actions in one turn with the toolset. Third, any `fine-grained-tool-streaming-2025-05-14` beta header is removed, because combining it with the toolset gives a 400 error. The replacement is per tool: `eager_input_streaming: true` on each user-defined tool that needs it. The toolset also doesn't accept `strict: true`.

**Text editor.** The only version that Claude Sonnet 5.6 takes is `text_editor_20250728`. Applications built for Claude Sonnet 4 name the tool `str_replace_based_edit_tool` and delete whatever code implements the `undo_edit` command.

**Code execution.** Applications from Claude Sonnet 4 that run code upgrade to `code_execution_20260521` as part of the same migration.

| Tool | Identifier for Claude Sonnet 5.6 |
|---|---|
| Computer use | `computer_toolset_20260801` |
| Text editor | `text_editor_20250728` |
| Code execution | `code_execution_20260521` |